**Seven IDs, one retirement date**

`claude-1.0`, `claude-1.1`, `claude-1.2`, `claude-1.3`, `claude-instant-1.0`, `claude-instant-1.1` and `claude-instant-1.2` were all retired on November 6, 2024. The first four belong to Claude 1 and the last three to Claude Instant. Retired means no longer available, so requests fail; on the Claude API, the Messages API returns a 404 `not_found_error`. The date applies to Anthropic-operated platforms, while partner-operated ones such as Amazon Bedrock set their own schedules.